**Q: Overnight we want to queue a pile of Claude requests that use an advisor model. I assumed a mid-generation consult rules out batching. True?**

No. Batch processing supports the advisor tool (beta, type `advisor_20260301`), which lets a faster executor model consult a higher-intelligence advisor model server-side during generation.

Usage detail stays available too, because `usage.iterations` is reported for each item in the batch. In that array, entries with `type: "advisor_message"` are billed at the advisor model's rates, and entries with `type: "message"` at the executor's. Read it per item when you total costs, since the top-level `usage` fields cover executor tokens only.